The General page in the Claude centralized management console (admin.claude.com, beta on Enterprise plans) shows the parent organization ID and lets parent owners and admins change the parent organization's name. That name appears wherever the parent is named, including the organization switcher. Before enrollment, the parent organization ID can be copied from Organization settings > Organization and access in Claude, or from Settings > Organization in Console.